`platform-apex-generate`, `platform-apex-anonymous-run` and `platform-apex-logs-debug` are Apex skills in the Salesforce Development plugin for Claude Code. `platform-apex-generate` is the primary authoring skill, covering class generation, refactoring and review. `platform-apex-anonymous-run` runs anonymous Apex from a `.apex` file or pasted snippet against the connected org, capturing the debug log and surfacing errors. `platform-apex-logs-debug` analyzes and troubleshoots Salesforce debug logs with 100-point scoring, and it triggers in cases such as governor limit hits and stack traces.